**We run a bootstrap server but have no MDM. How do devices find it?**

*I thought the bootstrap keys for Claude Desktop on 3P could only arrive in a pushed profile.*

A pushed profile isn't the only way. A bootstrap server is an HTTPS endpoint that your organization operates, and it returns each user's Claude Desktop on third-party (3P) configuration at sign-in. Without MDM (mobile device management), an administrator can hand users a small configuration file that holds only the bootstrap keys: `bootstrapUrl`, and optionally `bootstrapOidc` or request headers. The user opens **Developer → Configure Third-Party Inference…** and loads the file with **Import configuration**. Once the user signs in, the bootstrap server supplies everything else.